Bringing coursework from anthropic.skilljar.com into Claude Academy starts with the email address. Sign in to Academy with a Claude account registered to the same email you used on Skilljar; if you have none, you can create a free one. Then go to Your learning and use the banner labeled "Import your Skilljar progress", or choose that same option in Settings.